For a freight company's internal report, a platform engineer needs two columns per Slack channel: where the decision to switch Claude on came from, and where the choice of the place its sessions run came from. She hopes one piece of code can handle both.

One helper can, because the attribute names match. In the Anthropic Terraform provider's `anthropic_beta_claude_tag_slack_channels` data source, `items.sources.enabled` gives the settings level behind whether Claude is on, and `items.sources.environment_id` gives the level behind the environment or self-hosted runner pool that Claude's sessions run in. Each has these six read-only attributes:

- `default`
- `slack_channel`
- `slack_default`
- `slack_grid_channel`
- `slack_parent_channel`
- `slack_workspace`

For both settings, the nearest level that sets the value decides. The provider is in public beta, so breaking changes may require her to update the configuration later.